**Q: My understanding is that I can't share a deck with a coworker inside Claude when we use Claude Desktop via a third-party provider, but I can export it. Correct?**

Correct. In the Design and Slides beta on Claude Desktop with a third-party provider, announced November 19, 2026, neither designs nor decks can be shared with other users inside Claude. Both can be exported, and the formats differ by type. A slide deck exports to PowerPoint, PDF, and HTML. A design, such as a wireframe, exports to HTML, PDF, and PNG. HTML and PDF are therefore available for either kind of work, while PowerPoint is listed only for decks and PNG only for designs.